# How to poll a deployment on a fixed interval with `/loop` in Claude Code

Polling a deployment is one of the jobs that Claude Code's session-scoped scheduled tasks are made for, along with watching a PR, revisiting a slow build, and setting a one-time reminder. These steps use `/loop`, the bundled skill that re-runs a prompt while a session is open.

1. **Confirm the environment.** A loop runs on your machine, so the machine has to stay on and the session has to stay open. It can reach local files, and it inherits the session's MCP servers and permission prompts.

2. **Enter an interval and a prompt.**

   ```text
   /loop 5m check if the deployment finished and tell me what happened
   ```

   The interval can come first as a bare token such as `30m`, or last as a clause such as `every 2 hours`:

   ```text
   /loop check the deploy every 2 hours
   ```

3. **Pick a supported unit.** Use `s` for seconds, `m` for minutes, `h` for hours, or `d` for days.

4. **Read the confirmation.** Claude turns the interval into a cron expression, schedules the job, and replies with the cadence and the job ID.

5. **Check for rounding.** Cron has one-minute granularity, so seconds round up to the nearest minute, and 1 minute is the shortest interval available. Values such as `7m` or `90m` have no clean cron step. They are rounded to the nearest interval that has one, and Claude tells you which interval it selected.